**What does the JSON look like when polling a self-hosted environment's work queue succeeds? I'd like to see the field names.**

The Claude API's beta Poll for Work endpoint (`GET /v1/environments/{environment_id}/work/poll`) returns a `BetaSelfHostedWork` object. Its example 200 response, with placeholder values, is:

```json
{
  "id": "id",
  "acknowledged_at": "acknowledged_at",
  "created_at": "created_at",
  "data": {
    "id": "id",
    "type": "session"
  },
  "environment_id": "environment_id",
  "latest_heartbeat_at": "latest_heartbeat_at",
  "metadata": {
    "foo": "string"
  },
  "secret": "secret",
  "started_at": "started_at",
  "state": "queued",
  "stop_requested_at": "stop_requested_at",
  "stopped_at": "stopped_at",
  "type": "work"
}
```

The top-level `type` is `"work"` and `state` is `"queued"` here, while the nested `data` object has its own `id` and `"type": "session"`. The environment worker in the SDKs and CLI normally makes this call for you.